Can an agent running on `claude-haiku-5-5` or `claude-haiku-4-5-20251001` be given reusable, file-based domain expertise? It can, and so can agents on `claude-mythos-preview`, `claude-mythos-5`, `claude-mythos-5-1`, or `claude-mythos-5-2`, as well as on `claude-fable-5`, `claude-fable-5-1`, or `claude-fable-5-2`. These nine Haiku, Mythos, and Fable models are all on the supported list for skills in Claude Managed Agents, which is a beta feature.